**`Ctrl+K` and `Ctrl+U` in the Claude Code prompt**

`Ctrl+K` deletes from the cursor to the end of the line in the Claude Code prompt, and `Ctrl+U` deletes from the cursor back to the line start. Each one stores the deleted text so that it can be pasted later. In multiline input, repeating `Ctrl+U` clears across lines. On macOS, terminal emulators including iTerm2 and Terminal.app map `Cmd+Backspace` to `Ctrl+U`, so that key combination has the same effect there.